**Q: Are there any rules that the CA and the server certificate have in common on a Claude Enterprise MCP tunnel? I'd like one validation routine for both where possible.**

Two checks are worded identically for your own certificate authority (CA) certificate and for any server certificate that you issue. Each must be within its validity period, and each must use a signature of SHA-256 or stronger. A routine can apply both tests to both certificates.

Leave room for one exception on the CA side. With the "Your own CA" certificate option, being currently valid is not enough, because more than 90 days must also remain. The server certificate checks are relevant only when you issue that certificate yourself.